**Q: Tres supports 47 exchanges, so I can just bake that list into my version of the wallet upload flow, right?**

No. The `tres-wallets-upload` skill in the TRES Finance plugin for Claude Code does mention 47 exchanges, but only as the count when it was written. It tells Claude to always fetch the list live and never hardcode it. The authoritative list of exchanges that Tres Finance supports comes from this GraphQL query, run through the TRES MCP server:

```graphql
query GetAllValidatedExchanges {
  ledgerFilters {
    allValidatedExchanges {
      id
      displayName
    }
  }
}
```

Each result carries an `id` and a `displayName`. If `allValidatedExchanges` comes back empty, the skill's fallback is to inform the user and link to https://help.tres.finance.